Owners and Primary Owners are the roles that set up pre-inference prompt checks for a Claude Enterprise organization. To find the settings, they look under Data and privacy, where an admin page carries the "Enforce verdicts" switch. That page is named Inference hooks, after the feature that asks an AI security server to allow or deny each governed prompt.